# Questions and answers: Rakuten and Grafana in Anthropic's case for agentic coding

Agentic coding refers to AI agents that carry out whole development tasks autonomously. Anthropic's article on its key benefits cites Rakuten and Grafana among its examples.

**What does the Rakuten example show?**
Anthropic points to a seven-hour autonomous refactoring session at Rakuten as a demonstration of sustained technical work without human intervention. It supports the statement that tools like Claude Code can work for extended periods while maintaining context and building on previous work.

**Does every session run for seven hours?**
The article gives no fixed length. It says the duration depends on the complexity of the task and the requirements of the project.

**What did Grafana build?**
Grafana has a Claude-powered intelligent assistant through which users draw insights from observability data using natural language. Anthropic says such analysis used to be possible only for people with specialized query language expertise.

**What happens when someone puts a question to it?**
Given a question like "What's causing latency spikes in the checkout service?", Claude automatically finds the relevant metrics and builds appropriate queries in the PromQL and LogQL query languages. It also correlates data across systems and presents actionable insights. The article does not say which Claude model version the assistant uses.

**What does Anthropic infer for hiring?**
It argues that teams can stop hunting for rare combinations of expertise. They can recruit people with strong fundamentals and rely on agents to bridge gaps in specialized knowledge, so that diverse projects do not require specialist developers for every technology stack.